A construction company's developer rolled back a broken release of the service that vets Claude requests within a minute of Anthropic ceasing to call it. She wants verdicts flowing again immediately and is drafting a list of other settings to adjust at the same time.

In Inference hooks, offered to Claude Enterprise organizations only, sustained failures by the AI security server trip a circuit breaker and enforcement stops. Automatic recovery checks do not begin until 3 minutes after the trip, but nobody has to wait for them: an Owner can switch **Enforce verdicts** back on at any moment. The list of adjustments needs care, because configuration changes made by an Owner put an end to the automatic checks. Once an Owner has changed the configuration, she should not count on a probe to reset the breaker, and should ask the Owner to turn **Enforce verdicts** on.